# How to Filter Rate Limits with `anthropic_rate_limits` in Terraform

The `anthropic_rate_limits` data source belongs to the Anthropic Terraform provider, a public beta installed with `source = "anthropics/anthropic"`. It reads your organization's rate-limit entries into a read-only `items` list. None of its three arguments, `group_type`, `model` and `max_items`, is required. The steps below show each one in turn.

**Filter by group type.** A rate-limit group is the API, tool or family of models that an entry's limits apply to. Set the `group_type` string to one of six values: "batch", "files", "model_group", "skills", "token_count" or "web_search".

```hcl
data "anthropic_rate_limits" "batch" {
  group_type = "batch"
}
```

**Filter by model.** Set the `model` string when you want the single entry that contains a given model. Both full model names and aliases are accepted. Expect a 404 in two cases: the model is not found, or the model has no rate limits for your organization.

```hcl
variable "model" {
  type = string
}

data "anthropic_rate_limits" "one_model" {
  model = var.model
}
```

**Cap the number of items.** The `max_items` number sets the most items that the data source will fetch. Leaving it unset fetches everything, and a value of 0 has the same effect, so 0 does not mean "fetch nothing".

```hcl
data "anthropic_rate_limits" "first_ten" {
  max_items = 10
}
```